**My `<scratchpad>` trick used to improve reasoning. Still good on Claude Opus 5?**

*I built it by hand long ago: the prompt tells Claude to reason step by step inside tags before answering.*

On Claude Opus 5, test removing it. A hand-rolled scratchpad can conflict with the model's own thinking, and in Anthropic's support-desk evaluation, deleting one restored accuracy on Claude Opus 5. It falls into the category of stale text that no longer fits the model, which costs accuracy rather than money. Two other items in that category behaved the same way: removing a retired thinking setting and removing contradictory rules each restored accuracy on Claude Opus 5. The Claude Code command `/claude-api prompt-audit` flagged a scratchpad scaffold like yours in the support-desk example.